A client service associate is proofreading review notes for a retired surgeon. The private fund platform shows a large total that appears nowhere in the custodian's balances, and he wonders whether the number should be pulled until someone explains the mismatch. The `/pre-meeting` skill in Anthropic's Claude for Financial Advisors plugin addresses this case directly. It tells Claude that a gap between an alternative investments ("alts") platform's total and the custodian's totals is not a conflict, because the two systems hold different assets. The skill's instruction follows from that: "Never leave the alts total out because of it." The platform's own total therefore stays on the held-away alts line of the prep doc, cited to the platform and shown with its as-of dates where the platform gave them.